The `agent` field of `client.beta.sessions.create` tells a Claude Managed Agents session which existing agent to use. In the TypeScript SDK the reference has two shapes: the bare ID, or an object with `type: "agent"`, the `id` and a `version`. Either one requires the agent to exist already, which makes `agents.create()` the required first step.

```typescript
// bare ID
await client.beta.sessions.create({ agent: agent.id, environment_id: environment.id });

// object with a version
await client.beta.sessions.create({
  agent: { type: "agent", id: agent.id, version: agent.version },
  environment_id: environment.id,
});
```